Dev is a backend engineer adding question answering to a recipe site. He has a Claude API key in hand and a line that creates the language model object in LlamaIndex, but he has been hunting for the place where the key is supposed to go.

In the Claude Cookbook notebook "RouterQuery engine" (March 1, 2024), written in Python, the key is supplied through an environment variable named `ANTHROPIC_API_KEY`. The notebook sets it with `os.environ` first and then creates the LLM, Claude Opus 5.5, passing only the model name:

```python
import os
os.environ["ANTHROPIC_API_KEY"] = "YOUR Claude API KEY"

from llama_index.llms.anthropic import Anthropic
llm = Anthropic(model="claude-opus-5-5")
```

Dev replaces the placeholder string with his own Claude API key and keeps the same order, so the variable is set before the LlamaIndex objects are built and queried.